A help desk product sorts tickets into a short list of allowed labels, defined in a JSON schema as an enum (a fixed set of permitted values). The routing code compares labels exactly. On one deployment, a ticket falls through every branch because its label came back with different capitalization than the list uses.

The first thing to check is which model served the request. With Claude's structured outputs, some causes of problems differ on Claude 5.5 and earlier models, and enum values with different capitalization are one example. Anthropic covers these models in a separate guide, "Structured outputs on Claude 5.5 and earlier."

If the deployment runs Claude 5.5 or an earlier model, the developer should read the symptom against that guide. General troubleshooting advice for structured outputs may point to a different cause.